`OTEL_METRICS_INCLUDE_REPOSITORY` is a Claude Code environment variable that adds repository information to OpenTelemetry data. When its value is `true`, Claude Code tags metrics and events with `vcs.*` attributes, which identify the repository of the session. The default is to exclude these attributes. The variable requires Claude Code v2.1.269 or later.

```bash
export OTEL_METRICS_INCLUDE_REPOSITORY=true
claude
```